**Sharing a Claude plugin you created with coworkers**

*My team saw the plugin Claude built for me and now everyone wants it. Do they each have to rebuild it from scratch?*

They don't, provided you're on a Team or Enterprise plan. On those plans, a plugin you made with **Create with Claude** (the option in claude.ai and the Claude desktop app where Claude assembles the plugin from your description) can be shared from the plugin's own page. You have two routes. You can share it with specific people, which suits a few close teammates, or you can reach the whole organization by publishing it to your organization's library. Both routes are Team and Enterprise features.